**Q: What numbers does a company need to hit for Anthropic's idea-generation skill to flag it as a growth name?**

The growth screen in the idea-generation skill, part of the anthropics/financial-services repository, lists six criteria. Revenue growth should be above 15% year over year, and earnings growth should be above 20% year over year. The screen looks for revenue acceleration, which it defines as the growth rate increasing, and for expanding margins. It also wants a high return on invested capital, set at above 15%. The final criterion is strong net retention, a measure of revenue kept and expanded from existing customers. Its threshold of above 110% is stated specifically for SaaS (software as a service) companies.